# How to find which Bedrock guardrail filter blocked a request in the Claude apps gateway

The Claude apps gateway can record which Amazon Bedrock guardrail filter stopped a developer's request. The feature requires Claude Code v2.1.314 or later on the gateway server.

1. In `gateway.yaml`, add `guardrail_trace: true` to the Bedrock upstream (an upstream is a destination for inference). The key defaults to false and sits beside the `guardrail` block, not inside it.

   ```yaml
   upstreams:
     - provider: bedrock
       region: us-east-1
       auth: {}
       guardrail:
         id: gr-abc123
         version: "1"
       guardrail_trace: true
   ```

2. Restart the gateway.
3. Have the developer send the request again.
4. Search the audit log for `guardrail.trace` events by the developer's `email` or `sub` (user ID). The gateway writes one when a filter fired or the guardrail's action is `INTERVENED`.
5. Read every event that shares the `request_id`. A single streamed request can produce several events, and one of them can have an empty `filters` list.

Each event holds `request_id`, `sub`, `email`, `upstream`, `action` and `filters`. The `filters` list is empty when AWS sends no filter detail. Otherwise each entry gives `side` (`input` or `output`), `guardrail` (the guardrail's ID) and `policy`, the Bedrock policy and list, such as `contentPolicy.filters` or `sensitiveInformationPolicy.piiEntities`. An entry can also carry fields such as `action`, `name`, `type`, `confidence`, `filterStrength`, `score` and `threshold`.

The event names the filter but omits the text that it matched, including the `match` field of Bedrock's trace. Developers never receive Bedrock's trace data, because the gateway strips it from every reply, streamed or not.